**For a weekend prototype on Claude Managed Agents, what's the minimum I need after a person okays a custom tool call, and what does the shortcut cost me?**

The minimum is three actions in order: send the `user.tool_confirmation`, run the custom tool in your application, then send its `user.custom_tool_result`.

The cost is a race with interrupts. Suppose the session is interrupted while the person is still reading the request. The interrupt closes the call, the person approves anyway, and a client that follows only this sequence executes a call that is already closed. Before real users depend on the client, add one step: run the tool only after the server echoes your `allow` on the event stream, because a closed call's confirmation gets no echo.